**Q: A colleague told me the Zoom Video SDK for Linux gets its audio setting from a file called zoomus.conf in my home config folder. Is that right, and what goes in it?**

Your colleague is right. The PulseAudio guide in the Zoom plugin's video-sdk skill (anthropics/knowledge-work-plugins) creates `~/.config/zoomus.conf` as its first configuration step. It makes the directory with `mkdir -p ~/.config`, then writes a `[General]` section holding one line, `system.audio.type=default`:

```bash
mkdir -p ~/.config
cat > ~/.config/zoomus.conf << 'CONFIG'
[General]
system.audio.type=default
CONFIG
```

This file is part of setting up PulseAudio, which the Zoom Video SDK for Linux needs for its raw audio functions.